The operator of a customer-support agent wants a chart of each model call within a ticket: when it began, when it finished and how many tokens it used. So far he estimates tokens from the length of the replies.

Span events in Claude Managed Agents (beta) fit this job. They are observability markers that wrap activity for timing and usage tracking. `span.model_request_start` marks that a model inference call has started. `span.model_request_end` marks that the call has completed, and it includes `model_usage` with token counts.

His monitoring code can open a chart entry on the start event, close it on the end event, and record the counts from `model_usage` in place of the estimate. The field is named `modelUsage` in the Java and PHP SDKs and `ModelUsage` in the C# and Go SDKs.